**What an MCP tunnel route may point to**

An MCP tunnel route in Claude Enterprise, which is the entry that connects the tunnel's proxy to one internal server, has two permitted kinds of target. The first is an MCP server that requires OAuth. The second is that server's authorization server, if sign-in needs it. The authorization server needs a route for OAuth sign-in through the tunnel in two cases: it's inside your network, or its source-IP allowlist blocks Anthropic. Don't add routes to other kinds of servers in your Docker Compose deployment.